**Filling in a who-reads-what grid**

"Us, Anthropic, or both?" asks a new hire on a translation-app team, filling in a grid for the data in the company's bucket. Under Enterprise Frontier Safeguards (EFS, in beta), each of the three data categories gets a different answer.

| Category | Contents | Readers |
| --- | --- | --- |
| Sealed Safety Data | Prompts, responses, and model reasoning, encrypted in Anthropic's format | Not the team; it's for automated safety monitoring |
| Transcripts | Readable copies of prompts and responses | The team |
| Safety Correspondence | Safety Cases, Safety Notices, and Safety Case Responses | The team and Anthropic |

Two cells tend to surprise people. The team can't read Sealed Safety Data even though it owns the storage, and Anthropic's identities can't read the Transcripts in the customer's bucket. Only Safety Correspondence, which never contains prompts or responses, is marked "both."